**Content types exclusive to the local Microsoft 365 connector**

The local Microsoft 365 connector, which is built into Claude Desktop for deployments on third-party inference, works with four kinds of content that the Anthropic-hosted remote connector does not handle:

- SharePoint lists
- Sharing links
- HTML pages on SharePoint sites
- OneNote

Both connectors give Claude access to Microsoft 365, but these four are supported only by the local one.